The `handoff` skill in Anthropic's On-Call Kit says that each flag from its Drift check, the weekly review of whether tools and infrastructure changed under the playbooks, arrives as a proposal and never as an edit, following the kit's rule 9. It names three forms: "re-run Discover for this binding," a reference-file amendment PR, or "re-run the replay against post-change incidents", the last tied to the re-validation triggers in `eval/replay.md`. A quiet week with no drift gets a single line: "no drift detected."